The `x-api-key` header carries the server API key in requests to a self-hosted Claude Managed Agents server, such as the request that pauses an agent. It is the starting choice because a server has no single sign-on by default. When you hold a single sign-on token, drop that header and send the token as a bearer credential. The two alternatives as `curl` options are:

```bash
-H "x-api-key: $ANTHROPIC_API_KEY"
-H "Authorization: Bearer $ANTHROPIC_AUTH_TOKEN"
```